**My script calls `/v1/compliance/activities` without an `anthropic-version` header and it works fine. Do I actually need that header?**

Send it anyway, with an available version, on every request. `GET /v1/compliance/activities` tolerates a missing `anthropic-version` header by treating the request as version `2023-06-01`, which explains why your script runs. Some other Compliance API endpoints answer an omitted header with a 400 error, so the same script could break once it calls them.

Leaving the header out differs from sending it blank. On this endpoint, any value that isn't an available Claude API version, an empty string included, returns a 400 error.

```
anthropic-version: 2023-06-01
```